**Q: I run an MCP server that exposes tools to Claude. Is there a way for the same server to hand Claude skills too, instead of only tools?**

Yes. The feature is called Skills over MCP, and it lets an MCP (Model Context Protocol) server give Claude skills. A skill is a folder with a `SKILL.md` file and any other files that go with it. Skills over MCP is built on the MCP Skills extension, whose identifier is `io.modelcontextprotocol/skills`.

Your server names that identifier in the capabilities of its `server/discover` response, then answers `skills/list`, `skills/get`, and `resources/read`. The skills can load in supported Claude Code setups and, through connectors, in Claude chats on Pro, Max, Ultra, Team, and Enterprise plans. Some chats and setups can't load them.